# Arranging work in the Code tab of Claude Desktop

Claude Desktop v1.44121.1, released on 2026-09-02, reworked how a person lays out sessions, files and panes in Code, the part of the desktop app that runs Claude Code sessions.

**Sessions and panes.** The View menu gained a Split View submenu, which opens a new session either beside the current one or below it. Side panes are the panels that accompany a session, such as diff, terminal, plan and preview. From this version, these panes and others like them could open in a window of their own.

**Files.** The Files pane changed to open files as tabs next to a file tree that can be collapsed. A single click opens a preview tab, several files can be selected at once, and the right-click menus became richer. PDF, Word, Excel and PowerPoint files received inline previews.

**Output styles.** The release brought Claude Code output styles to the app. Two routes let a person view and switch styles: the "Output style" submenu in the session menu, and this command:

```
/output-style
```

A "New style…" option drafts a custom style from a description written in plain language, and the default style is chosen in Settings › Claude Code.

**Starting from a file.** One general change in the same version sits outside the Code tab. Claude was added to the "Open with" menu for common work files, including spreadsheets, PDFs, Word and PowerPoint documents, text files and images. That entry arrived on macOS and on Windows, where it covers Microsoft Store and MSIX installs.